**We plan to double our Activity Feed pollers and give each a fresh key for more headroom. Will that work?**

Extra keys add no capacity. The Compliance API's shared limit is 600 requests per minute for each parent organization, and it is one budget across every key under that parent and every `/v1/compliance/*` endpoint. For scheduled polling of the Activity Feed, add up the requests from all keys, linked organizations and concurrent workers, and keep that total below the shared limit. Have the workers read `anthropic-ratelimit-requests-remaining`, which reports the budget left in the current window, and slow down as it falls rather than waiting for a 429. A standalone Claude Console organization has no parent, so the 600-request budget applies to the organization itself.